**Can I stop listening once my workflow run ends?**

*New to Claude Managed Agents here. I got `workflow_run.status_ended` for the only run I knew about, so I figured I could close the stream. Is that safe?*

Keep reading. When a workflow run ends (a run is one background execution of the program the agent wrote to coordinate many agents), the agent reads its result, and at that point it can start another run. A client that quits at the first `workflow_run.status_ended` can miss that second run.

In Managed Agents (beta), check again for open runs before you conclude anything. Record each `workflow_run.created`, clear it on the matching `workflow_run.status_ended`, and finish only when none is open and a `session.status_idle` with `end_turn`, not caused by your own request, arrives afterward.